**Comparing tool names in the Frontify plugin for Claude**

The Frontify plugin, found in the Claude marketplace on claude.com, makes brand guidelines, assets and creative templates held in Frontify reachable wherever someone is working in Claude. Users phrase searches of that material in everyday language, and they can have on-brand creative generated from approved templates. Several of the plugin's listed tools have similar names, and setting them side by side shows how they differ.

**New asset or new revision.** Four tools vary along two lines: whether the name refers to creating an asset or adding a revision, and whether it ends in `_from_url`.

| Action in the name | Base form | URL form |
|---|---|---|
| Create an asset | `frontify_create_asset` | `frontify_create_asset_from_url` |
| Add a revision | `frontify_add_asset_revision` | `frontify_add_asset_revision_from_url` |

**Display or get.** Two tools carry the verb "display": `frontify_display_assets` for assets and `frontify_display_templates` for templates. Retrieval tools use "get" instead, as in `frontify_get_assets_data` and `frontify_get_brand`. Assets therefore appear under both verbs, with one tool to display them and another to get their data.

**Export or cancel.** Creative output has a tool for exporting, `frontify_export_creative`, and a counterpart for cancelling exports, `frontify_cancel_creative_exports`. The first name ends in the singular "creative", while the second ends in the plural "exports".

**Two uses of "url".** The tool `frontify_generate_url` is named for generating a URL. It is distinct from the two `_from_url` tools in the table, whose names treat a URL as the origin of an asset or a revision.